Which model does a helper use when a Claude Managed Agents (beta) workflow run creates it without a listing in `workflows.predefined_agents`? It runs on whatever model the session agent has. Its instructions are a system prompt that the workflow supplies, and its capabilities are inherited: the session agent's skills, `mcp_servers` and `tools`, with permission policies on the tools unchanged. Inheriting the complete set is current behavior and not an API guarantee. A helper built this way is known as an agent the workflow defines.